Sofia, a bioinformatics researcher, has one Claude Code slash command that she would like to run on a particular Claude model every time, whichever one her conversation happens to be using. She is unsure whether a command can make that choice for itself.

It can, through the `model` field in the YAML frontmatter at the top of the command file. This field specifies which Claude model executes the command. It is an optional string, and the plugin-dev plugin's frontmatter reference lists three values: `sonnet`, `opus` and `haiku`. If the field is omitted, the command inherits the model from the conversation. To fix the choice, Sofia adds one line:

```yaml
model: opus
```

Her other commands, which have no such line, continue to use the conversation's model.